A bike-rental service receives a flood of short customer messages, each needing a label such as billing, damage or booking. The developer's keyword rules keep mislabeling them, and the manager's only requirement for a replacement is "fast and cheap."

On the Claude API, "fast" and "cheap" both lead to Claude Haiku 5.5, model ID `claude-haiku-5-5`. It is the low-cost model for high-volume, latency-sensitive work such as classification and routing. The same ID applies when someone says "haiku", "haiku 5.5", "newest haiku" or "latest haiku". For prompts of 100K tokens or fewer, Claude Haiku 5.5 costs $0.10 / $0.50 per million tokens (MTok), and above that size $0.50 / $2.50. The rental messages are short, so the developer sends them to `claude-haiku-5-5` at the lower rate.